An effort sweep runs a sample of your own traffic through one Claude model at two or three levels of effort, the parameter that governs thinking, tool calling, and self-verification. It belongs before any decision to add a second model. The sweep yields a curve of accuracy against cost per task, and that curve is the baseline that any multimodel strategy on the Claude Platform must beat.